**Q: An MCP server example I'm reading has `import httpx2`. Is the "2" a typo, or is that another package I have to go and install?**

The name is correct, and there is nothing extra to install: `httpx2` is an HTTP library that comes with the MCP Python SDK. An MCP server's tools can use it to call the backend API they wrap. Create one client near the top of `server.py` and let all the tools share it:

```python
import httpx2

# your tools use this connection to call the booking API
api = httpx2.AsyncClient(base_url="https://booking.example.com")
```

The address here belongs to a fictional room booking API, so replace `base_url` with your own API's address. A tool such as `book_room` then sends its request with `await api.post()`.